`ArtifactView` is the component to modify when a Claude app's flow needs something that the prebuilt `/claude-api hillclimb` eval viewer does not cover. It lives in `report/frontend/atoms.jsx`. After the edit, the viewer is rebuilt with `frontend/scripts/build.sh`. One caveat applies: the frontend sources are not extracted with the claude-api skill, so the extracted skill files alone do not include them.